# Worked example: one Cloud site and one Data Center instance

An admin setting up Claude Tag has two Atlassian systems: a Cloud site at `your-domain.atlassian.net` and an older, self-hosted Jira on Atlassian Data Center.

**Choosing the route for each.** The Cloud site goes through the **Jira & Confluence** entry under **Organization settings > Claude Tag > Claude's connectors**, using a dedicated Atlassian account's email address and an API token created without scopes. The Data Center instance can't use that entry, since Data Center expects a personal access token as a Bearer header. A custom connector is Claude Tag's option for Atlassian setups the built-in entry leaves out, so the admin adds one with the **Bearer** credential type and the instance's hostname under **Allowed websites**. If the environment is Anthropic-hosted, the instance must be reachable over the public internet.

**Testing the Cloud connector.** In a channel where the connector is on, the admin opens a new thread and sends a message in this form, with a real issue key in place of `PROJ-123`:

```text
@Claude can you read PROJ-123 from Jira?
```

Afterward the admin opens Atlassian's audit log, where the call appears under the dedicated account that was created for Claude.

**Briefing the team.** A teammate wants Jira data in a planning thread that began before the connector existed. The admin explains the difference: any new thread gets the connector without being told, while in an existing thread the teammate has to name the service, for example by asking Claude to use Jira to look up the issue.